To see who has been buying or selling a crypto token lately, or how whales, exchanges, fresh wallets and Smart Money are moving it, a Claude user needs token flow data from the blockchain. Following these flows is one of the capabilities described on the Claude marketplace listing for the Nansen plugin, which supplies Claude with onchain data from Nansen.